A university IT developer's application depends on several cloud services and data stores that he can't reproduce on a test machine. He wonders whether AI-assisted security scanning has to wait until he can.

It doesn't, according to Anthropic's guide "Using LLMs to secure source code" (May 27, 2026), written about working with Claude Opus. When a representative sandbox is impractical because of cloud dependencies, data stores or other real-world complexities, Anthropic says to start with discovery, having models look for vulnerabilities in the source code. Anthropic states that frontier models are good at finding vulnerabilities from source code analysis alone, and that several teams, including its own, have found this effective.

The trade-off comes at verification: without a running target, findings can't be proven with a proof of concept (PoC), so he should budget more time for it. He can invest in a sandbox later, once the volume of findings justifies it.